Browsing Discover under Customize → Connectors in Claude on the web or desktop may not turn up an entry for Anthropic's learning site if it hasn't reached the directory yet. The workaround takes two values: the URL https://academy.claude.com/mcp and the name "Claude Academy". Entering them as a custom connector adds the Claude Academy connector, which lets Claude search and read Academy's courses, tutorials, and use cases.